**Our ops dashboard runs a cron job every minute to check whether Managed Agents sessions have changed. It feels wasteful. Can Anthropic just tell us?**

It can. Managed Agents webhooks are POST requests that Anthropic sends to an HTTPS endpoint you run whenever a Managed Agents resource changes state. They are an alternative both to polling, which is what your cron job does, and to holding a server-sent events (SSE) stream open.

You register the endpoint in the Console under Manage -> Webhooks and subscribe it to the event types you need, such as `session.status_idled`. Every delivery is HMAC-signed. The payload is thin, containing only the event type and resource IDs, so your handler fetches the resource on receipt to get its current state.